**Q: We're about to start a brand-new push on Instagram and TikTok. Which part of the Adspirer Social Ads plugin handles building campaigns from scratch?**

New builds belong to `adspirer-social-campaign-launch`. This skill in the Adspirer Social Ads plugin for Claude plans and creates Meta and TikTok campaigns through Adspirer, and Instagram falls under Meta Ads along with Facebook. It is meant for new paid-social campaign builds that involve approved budgets, targeting, creative, paused creation and readback. Paused creation means a campaign built by `adspirer-social-campaign-launch` begins in the paused state.